A colleague keeps revising the translation agent that Pavel's localization lead delegates to. Pavel wants his lead agent to stay on version 3 of the translator, follow the newest glossary agent, and be able to hand work to a copy of itself.

Agent references in the `multiagent` configuration of Claude Managed Agents (beta; `POST /v1/agents` with `anthropic-beta: managed-agents-2026-04-01`) cover all three. A `{"type": "agent"}` object takes an `id` of 1–128 characters and an optional `version`, which must be at least 1; leaving `version` out selects the latest. `{"type": "self"}` means the agent that owns the configuration, and the server resolves it to a concrete agent reference.

```json
"multiagent": {
  "type": "multiagent_20261001",
  "subagents": {
    "type": "enabled",
    "predefined_agents": [
      {"type": "agent", "id": "TRANSLATOR_ID", "version": 3},
      {"type": "agent", "id": "GLOSSARY_ID"},
      {"type": "self"}
    ]
  }
}
```

The two IDs shown are placeholders.